# The Three Feature States of the Model Context Protocol

The Model Context Protocol (MCP) specification is published in revisions, and the features inside it have a life of their own. SEP-2596, "Specification Feature Lifecycle and Deprecation Policy", describes that second lifecycle. It is a Process-type SEP that Den Delimarsky (@localden) wrote and sponsored, created on 2026-04-17.

The policy has four parts: three feature states, the criteria and procedure for moving a feature between them, a minimum window between deprecation and removal, and the documentation that each transition needs. Together they aim to give SDK authors and implementers a predictable timeline for planning migrations. This lifecycle is separate from the revision lifecycle of the specification document.

At any moment a feature holds exactly one state.

**Active.** The feature belongs to the Current specification revision, and no removal is planned. Implementers follow its normative requirements.

**Deprecated.** The specification still contains the feature, but its removal is scheduled and a migration path is documented. New implementations SHOULD NOT adopt it. Existing implementations SHOULD migrate before the earliest removal date.

**Removed.** The feature has been deleted from `draft`, so the next Current revision will not contain it. Its text survives in the Final revision where it last appeared, a Final revision being one that a later revision has superseded. Implementations that target the next Current revision MUST NOT depend on it.

The wording tightens along the way: a Deprecated feature carries SHOULD-level guidance, while a Removed feature carries a MUST NOT.

SEP-2596 has reached Final status and is preserved as a historical record of the accepted design. Protocol changes made after finalization do not appear in it, so the current MCP specification and its changelog are the authority on requirements.